`relay disconnected, reconnecting` is an expected line in the tunnel client's log for a Claude Enterprise MCP tunnel, where `relay` means Anthropic's tunnel endpoints. Anthropic can close a connection at any time, such as during its own deployments. The tunnel client reconnects by itself, and new requests use another open connection. Troubleshoot only if the `attempt` value keeps rising, all connections stay down for more than 1 minute, or a pod stops being Ready. On Helm with the install name `mcp-tunnel`, run `doctor` on a pod that isn't Ready:

```bash
kubectl -n mcp-tunnel exec <pod> -c tunnel-client -- \
  /tunnel-client doctor --config /etc/tunnel-client/config/tunnel-client-config.yaml
```